A real-estate listings startup drafts property descriptions with Claude. Its backend lead has been sketching a home-made pipeline to keep the traffic's data in the company's own cloud storage, with colleagues doing any reviewing, and wonders whether Anthropic already offers something similar.

Enterprise Frontier Safeguards (EFS), currently in beta, fits that description. EFS is Zero Data Retention (ZDR) for eligible organizations that use Claude's most capable models. Anthropic doesn't retain the prompts and responses, and what EFS calls Sealed Safety Data is written to storage that the customer owns.

EFS has two parts, and it includes both: customer-owned storage, and review of Safety Cases by people at the customer's organization. The startup therefore needs storage of its own and staff who will do the reviews. Eligibility comes first, and Anthropic confirms it after the organization applies.